**What is the Remote connector I keep seeing in the Claude marketplace?**

It is a listing in the Claude marketplace on claude.com for Remote, a company that, according to the listing, operates global employment. The page carries an "Add to Claude" option and sums up the connector in one line: "Connect any AI to your Remote employment infrastructure." The connector, which the listing calls Remote MCP, links an AI tool to the employment infrastructure that Remote operates. The listing also names the individual tools it provides, such as `get_payroll_calendar` and `list_employee_documents`.